# When two requests can share a prompt cache entry

Three properties must be the same for one request to read what another cached: the model, the speed, and the prefix, which is the beginning of the request. Even then, requests from different organizations never share, and some providers also keep workspaces within one organization apart. Claude Code sessions see a narrower scope in practice, one machine and directory, because local details enter their prefixes. The broader rules described here belong to the underlying API cache.